Clarity AI's listing in the Claude marketplace names three audiences for its plugin: ESG analysts, portfolio managers and compliance teams. The listing calls the plugin "ideal" for these groups as they prepare for the regulatory transition to SFDR 2.0, the European Commission's proposed framework, before final rules are published. The plugin simulates how investment funds may be classified under that proposal.